**Recognizing the `bash_20241022` tool definition**

A tool definition in the beta Messages API that pairs the name `"bash"` with the type `"bash_20241022"` may carry extra settings, none of them required. The booleans `strict` and `defer_loading` can be present, as can `input_examples`, `cache_control` and `allowed_callers`. For instance:

```json
{"type": "bash_20241022", "name": "bash", "allowed_callers": ["direct"], "defer_loading": false}
```

The object with this shape is called `BetaToolBash20241022`, and it is distinct from the separately versioned `BetaToolBash20250124`.